**Approved, so can the first EFS customer go straight to production?**

*Anthropic approved our very first Enterprise Frontier Safeguards (EFS) customer this morning, and the data goes to our bucket. I assumed approval means the plumbing is proven. Flip the switch?*

Not yet. For your first customer, verify the setup before any real request goes out. Since you hold the bucket, verification means sending test requests through the workspace with EFS on, each carrying that customer's user profile ID in the `anthropic-user-profile-id` header. Choose the content with care: Anthropic attributes those test requests to the customer whose ID is on them, so keep the content harmless.